**Q: How do I stop Claude Desktop on Windows from updating itself? We want to test each build before rollout.**

Set the `disableAutoUpdates` policy to 1. Left alone, Claude Desktop for Windows looks for updates about every four hours and installs them on its own, independent of what your MDM (mobile device management tool) has assigned. With the policy at 1, the MDM becomes the owner of versions.

From then on, delivering updates is your job: push new MSIX builds of Claude Desktop through the MDM on whatever schedule suits your testing. The policy belongs to Claude Desktop's enterprise configuration settings. Make this choice before deploying, so that the in-app updater and the MDM don't end up conflicting.